**Identity provider sign-in for Amazon Bedrock**

Identity provider sign-in is an authentication approach for Claude Desktop on 3P, available in Claude Desktop 2.7032.0 or later. It fits organizations whose proxy in front of Amazon Bedrock validates tokens from an OpenID Connect identity provider such as Microsoft Entra ID or Okta. Each user signs in with that provider. The app then sends the user's token as `Authorization: Bearer` on every inference request to the proxy at `inferenceBedrockBaseUrl`, and the proxy calls Amazon Bedrock with its own AWS credentials.